**Q: I'm new to the admin side of Claude. How do I see who's in an RBAC group, and add or remove people?**

Three beta organization endpoints in the Claude API handle membership of an RBAC (role-based access control) Group:

```
GET    /v1/organizations/rbac_groups/{rbac_group_id}/members
POST   /v1/organizations/rbac_groups/{rbac_group_id}/members
DELETE /v1/organizations/rbac_groups/{rbac_group_id}/members/{user_id}
```

The `GET` lists the group's members. A `POST` to the same path adds a User to the group. The `DELETE` removes a User, who is named by `{user_id}` at the end of the path. Adding and removing do not work for every group: when an identity provider provisioned the group (source type `"scim"`), its membership cannot be modified via the API.